**An editor plugin's restrictions vanish on company machines**

Tomasz maintains an IDE extension that starts Claude Code and supplies it with a few managed settings. They work on his home computer. On office machines, where administrators have deployed a policy, the extension's settings seem to be ignored.

This is the default value of the Claude Code managed setting `parentSettingsBehavior` at work. The default is `"first-wins"`, under which Claude Code can ignore the settings supplied by the host (the process that embeds it) when an admin source supplies the policy. To have the extension's settings applied, the administrators would set the key to `"merge"` in their managed settings.

One case has a different default. In a Claude Desktop Code tab session where a gateway's `code` settings apply, `parentSettingsBehavior` defaults to `"merge"` instead of `"first-wins"`.